A finance partner for an engineering department worries that per-person limits on AI tools will make developers stop mid-task to ask permission. Satispay, the Italian payment network, avoided this, according to Anthropic's case study. It managed spend on Claude Code at the budget level rather than per seat, so no one paused mid-task to justify reaching for a more capable model. Engineers chose between Claude's Opus and Sonnet models depending on the task, with full access to the 1M-token context window, the amount of text a model can work with at once. The spending covered four uses named in the case study: writing new code, modifying existing services, navigating unfamiliar parts of the codebase, and running a Claude review pass before human review.